**Q: My hunch is that pulling PayPal transactions for one date range after another, in a quick loop, can get the requests blocked. Is that a known problem for the Small Business plugin?**

Your hunch is right. The content-strategy skill in Anthropic's Small Business plugin says that calling PayPal's `list_transactions` multiple times in rapid succession may trigger rate limiting, and it names looping through date ranges as the example. When PayPal limits the rate of calls, it returns 429 errors.

The skill describes this as something that may happen, not something that happens on every loop. It matters because, without retry logic, the skill fails mid-analysis when it should degrade gracefully. Its bad example is a call to `list_transactions`, a 429 error, and then a crash.